**"Finetuning Claude 3 Haiku on Bedrock"**

"Finetuning Claude 3 Haiku on Bedrock" is a Claude Cookbook tutorial by David Hershey, dated August 2024 and filed under Fine-Tuning. It is a step-by-step guide to finetuning Claude 3 Haiku on Amazon Bedrock for custom tasks. The guide was written for Claude 3 Haiku, an older model, and for the Amazon Bedrock platform.